**The Lucid plugin for Claude: an overview**

Lucid is a plugin in the Claude marketplace, listed at claude.com/marketplace/plugins/lucid with an "Add to Claude" button. Its stated purpose is to create diagrams, flowcharts, process maps and whiteboards that a team can edit in Lucidchart and Lucidspark.

The plugin is made up of six skills. Each skill has a name and a description of what it does, and the descriptions also indicate when the skill applies:

1. creating-lucid-skills
2. find-and-use-lucid-templates
3. lucid
4. lucid-audit-artifacts
5. lucid-create-flowchart
6. lucid-diagram-bpmn

One skill is simply called lucid, the same name as the plugin. According to the marketplace listing, it is used when working on Lucidchart or Lucidspark tasks. Those tasks include searching for or listing documents, fetching or summarizing their content, and creating or editing diagrams. Exporting, sharing and commenting fall under it too, as does working with Lucid IDs and URLs.

A second skill, find-and-use-lucid-templates, concentrates on the moment when a new document is made. The listing describes it as a guide for creating new documents, one that explains how and when to use template documents. Its aim is for new documents to align with four things: company standards, user preferences, best practices and stable formatting.

The two skills therefore differ in scope. The lucid skill names a range of actions, from finding a document to sharing it, while find-and-use-lucid-templates is guidance about the use of templates for new documents.